# Questions and answers: the February 16, 2027 change to Claude Code plan mode

**What changes?** In plan mode, Claude explores with shell commands before proposing changes, and the auto mode classifier, a reviewing model, can vet those commands. From February 16, 2027, permission prompts can replace that vetting in certain sessions on Claude Code v2.1.348 or later.

**Our team uses Amazon Bedrock. Are we included?** Yes. Cloud provider sessions and Claude apps gateway sessions are covered. So are VS Code extension sessions where VS Code's telemetry setting is off, and sessions that disable feature-flag fetching through an environment variable set outside the repository's settings files.

**Will every command ask?** No. You approve the commands that the classifier would have reviewed. Those in the built-in read-only set, and those approved by an allow rule, can proceed without a prompt.

**What about unattended runs?** A `-p` or Agent SDK run in which nothing can answer a permission prompt is exempt, along with cloud scheduled tasks and Desktop scheduled tasks that nobody has joined. Going into plan mode directly from auto mode is exempt as well.

**How does `dontAsk` mode fit in?** Arriving in plan mode from `dontAsk` removes those exemptions, and Claude Code denies commands that need approval instead of asking.

**Which rule governs a terminal session with bypass permissions available?** For interactive terminal sessions, that case is matched ahead of the other plan-mode rules for shell commands. Planning commands there can run with no classifier review and no prompt.